A homeowners' association gets its monthly newsletter as a PDF, and Grace's Python script has Claude write the copy. Since the text goes straight into a layout template, she reasoned that receiving it piece by piece had nothing to offer, and she dreaded writing a handler for every event.

Streaming is still the default to choose in the Claude API's Python SDK, and it requires no event handlers. Open the stream and call `.get_final_message()`. It returns the complete response, and the request gains timeout protection from being streamed.

```python
with client.messages.stream(
    model="claude-opus-5-6",
    max_tokens=64000,
    messages=[{"role": "user", "content": "Write this month's newsletter"}]
) as stream:
    final_message = stream.get_final_message()
```

There is no loop and nothing is printed. The script ends up holding one whole message, with text and usage already assembled by the SDK, which is all her template step needs.